# Troubleshooting: Claude Desktop bootstrap server with Microsoft Entra ID

These entries apply when Claude Desktop signs users in with PKCE against Entra ID and fetches its configuration from a bootstrap server, the HTTPS endpoint your organization hosts.

**The first sign-in works, but token refresh fails with `AADSTS90009`.**
Look at the scope. The form `api://CLIENT_ID/.default` succeeds on the initial authorize and breaks on the refresh grant when the client and the resource are the same application. Replace it with the bare-GUID form `CLIENT_ID/.default`.

**The server rejects tokens because `iss` or `aud` doesn't match.**
Inspect the token. An `iss` of `https://sts.windows.net/TENANT/` with an `aud` of `api://CLIENT_ID` marks a v1-format access token, which is what a new app registration emits by default. Open the registration's **Manifest** and set the accepted-token-version field to `2`. Depending on the manifest view, the field is named `accessTokenAcceptedVersion` or `api.requestedAccessTokenVersion`; set the one you see. Where the manifest can't be changed, the bootstrap server has to accept the v1 form as well as the v2 form.

**The token is valid but carries no `groups` or `roles`.**
That is Entra's default for access tokens; of these identity claims, only `oid` is always present. There are two remedies. Turn on the groups claim under App registration → **Token configuration**, or define **App roles** and assign users through **Enterprise applications**. Use the one that produces the claim your server reads. (On Okta, the counterpart is a custom authorization server with an audience that your bootstrap server validates, plus a `groups` claim with a group filter.)

**A user was moved to another group but still has the old settings.**
No profile needs to be pushed to the device again. Claude Desktop picks up the directory change at its next refetch, yet the new configuration only takes effect the next time the user's app launches.